**Long-lived connections in the `2025-11-25` tasks flow**

Experimental MCP tasks in the `2025-11-25` specification pushed implementers toward persistent connections. On seeing `input_required`, the client had to open a call early, giving the server an SSE stream over which to send elicitation or sampling requests, and that call stayed blocked until the whole operation finished. SEP-2260 bans unsolicited server-to-client requests, which removes the justification for the blocking. The method at fault was `tasks/result`, described as a blocking trap in the Model Context Protocol proposal SEP-2663, created on 2026-04-27.